**Q: We have several organizations under one parent, and I don't want SCIM putting every employee into all of them. Can I scope it?**

Yes, combine SCIM directory sync with group mappings, which link Identity Provider (IdP) groups to roles in Claude or Claude Console. A user in at least one mapped group is then provisioned automatically, with the appropriate role, to only the organization or organizations under the parent where that group is added. SCIM without mappings provisions assigned users to every organization joined to the parent.

Role and seat type changes also propagate automatically from group membership, and revoking group access removes the user automatically. SCIM requires an Enterprise plan, or a Console organization with its own parent organization or an Enterprise parent. Team plans can't use it.